**Code review: the answer step of a Pinecone RAG notebook**

The Python below comes from the Claude Cookbook's Pinecone retrieval-augmented generation (RAG) tutorial, published February 18, 2024 for claude-2.1. `results_list` holds product descriptions retrieved from Pinecone, `USER_QUESTION` is the shopper's question, and `client` is an `anthropic.Anthropic` client.

```python
def get_completion(prompt):
    completion = client.completions.create(
        model="claude-2.1",
        prompt=prompt,
        max_tokens_to_sample=1024,
    )
    return completion.completion

def format_results(extracted: list[str]) -> str:
    result = "\n".join(
        [
            f'<item index="{i + 1}">\n<page_content>\n{r}\n</page_content>\n</item>'
            for i, r in enumerate(extracted)
        ]
    )
    return f"\n<search_results>\n{result}\n</search_results>"

def create_answer_prompt(results_list, question):
    return f"""\n\nHuman: {format_results(results_list)} Using the search results provided within the <search_results></search_results> tags, please answer the following question <question>{question}</question>. Do not reference the search results in your answer.\n\nAssistant:"""

answer = get_completion(create_answer_prompt(results_list, USER_QUESTION))
```

**The tag layout is deliberate.** The tutorial describes this structure as a search template Claude has been trained with. Each description sits in a `<page_content>` element inside an `<item>`, `i + 1` makes the numbering start at 1, newlines separate the items, and one `<search_results>` pair encloses the set.

**Evidence precedes the request.** The prompt opens with the formatted results. Only afterward does it tell Claude to use what is inside the `<search_results></search_results>` tags, and it marks off the user's words with `<question></question>`.

**The last instruction shapes the reply.** The prompt ends by telling Claude not to reference the search results. The sample claude-2.1 answer complies: it goes straight to gift advice about science kits and says nothing about retrieved items.

**The call pattern belongs to an older model.** The whole prompt is a single string framed by `\n\nHuman:` and `\n\nAssistant:`. It is sent to `client.completions.create` with `max_tokens_to_sample=1024`, and the reply is read from `completion.completion`. A reader reusing this code should know that this shape was written for claude-2.1.